A data science team lead has added a package registry to Allowed network hosts and set up the Microsoft 365 connector for Claude Desktop with Claude for Government. Package installs still can't reach the registry, and he assumed that the portal settings were enough.

The agency's network has to permit these destinations too. For tools and connectors in Claude Desktop, allow:

- the hosts added to Allowed network hosts, such as package registries
- the addresses of any connectors configured on the Config page, including Microsoft 365 if that connector is set up
- the telemetry collector, if one is set

He sends the network team the registry's host and the addresses for the Microsoft 365 connector. His agency has set no telemetry collector, so that item doesn't apply to him.